One freelance translator keeps a single chat with Claude open for everything. It began with a contract, moved on to a restaurant menu, and now holds questions about invoices. His messages are brief, so he figures each one uses very few tokens.

The length of his latest message is only part of the picture. Every turn of a conversation with Claude re-sends the whole context window, meaning all the material the conversation currently holds. His one-line invoice question travels together with the contract and the menu.

He can be deliberate about when to start a new session. If the next job depends on what came earlier, staying in the conversation keeps that material in context. If the invoice question has nothing to do with the earlier translations, a fresh session stops the old conversation from being sent again each turn.